A student building a recipe assistant forgot to guard against zero servings, and he wonders what Claude is told when his function blows up:

```py
from anthropic import beta_tool

@beta_tool
def per_serving(total_grams: int, servings: int) -> str:
    """Divides a total weight across servings."""
    return str(total_grams / servings)
```

With `servings` at 0, Python raises `ZeroDivisionError`, a plain exception. The Anthropic Python SDK handles a plain exception from a tool in two ways: it sends the exception's `repr()` to the model as a text error, and it logs the exception. So Claude receives Python's own representation of the error, and the student finds the failure in his log.

To choose the wording himself, he can check `servings` first and raise `ToolError("servings must be at least 1")`, imported with `from anthropic.lib.tools import ToolError`. That is the SDK's intentional error response. It can also hold content blocks such as images, and it is not logged.